A software tester is checking an online auction site, with a seller's view open in one browser and a bidder's view open in another. Before choosing an automation tool for her AI assistant, she has one question: would she have to disconnect from the first browser each time she turns to the second?

Kapture Browser Automation addresses this in its Claude marketplace listing, where the last key feature reads "Support for multiple simultaneous browser connections". More than one browser connection can therefore be active at the same time. Kapture controls browsers through a Chrome DevTools extension and serves as a bridge to clients of the Model Context Protocol (MCP). Navigating and controlling browser tabs is another of its listed features, and its tools include `list_tabs`, `tab_detail`, `new_tab` and `close`.